**Q: If the Claude Messages API answers `thread_not_found`, am I right that the way out is to resend the whole conversation and start a new Thread?**

Yes. The `thread_not_found` error, which comes with HTTP status 404, means that no usable Thread state was found for the `previous_message_id` you sent. That field names the earlier response your request was trying to continue from. The fix in the Claude Messages API is to replay the full conversation with this setting, which starts a new Thread:

```
thread: {"type": "create"}
```

The 404 status sets it apart from other Thread errors such as `thread_already_continued` and `thread_fingerprint_mismatch`, which return HTTP 400.